**`await using` with `unstable_v2_createSession()`**

`await using` is the TypeScript declaration form that makes a Claude Agent SDK V2 session close automatically. A session created by `unstable_v2_createSession()`, part of the V2 Session API (`unstable_v2_*`), auto-closes when its variable is declared this way. The automatic close is tied to the `await using` declaration at the start of the line below:

```typescript
await using session = unstable_v2_createSession({ model: 'sonnet' });
```